Midway through live conversations, a warehouse-inventory agent on Claude Haiku 5.5 needs a corrected description for its stock lookup tool. Editing the definition in place would invalidate earlier `thinking` blocks, because preserved thinking on the Claude API requires the tool set to match the one recorded in each block's `signature`. The developer insists that running conversations see the correction.

The `mid-conversation-tool-changes-2026-07-01` beta allows a strictly append-only route. Because `tool_addition` refers to tools by reference, the revision needs its own name:

1. Declare the revised tool under a new name with `defer_loading: true`.
2. Announce the new name with `tool_addition`.
3. Withdraw the old name with `tool_removal`.

This is valid but not the simplest choice. Without the `inline-tools-2026-09-15` beta, the recommendation is to freeze the tool's text for the conversation. With that beta, send the changed definition by value.